Kwame, a network administrator at a university, let Claude's sessions reach a library catalog by naming only its host. He now wants to confirm which request types and ports the stored rule covers.

The answer is in the response of Create Bundle Domain, the Claude API's beta Claude Tag endpoint for adding an allow or block rule to a Bundle. The returned `match` object describes the covered requests through five fields: `condition`, `hosts`, `methods`, `path_patterns`, and `ports`. In Anthropic's example response for an allow of `example.com`, `condition` is null, `methods` is `["GET", "HEAD", "OPTIONS"]`, and `ports` is `[443]`. Those method and port values are the defaults for an allow. `condition` holds a CEL expression that the requests also fit; it is null when there is none, and this API cannot set it.